# Design note: a multi-customer gateway in front of Claude

**Context.** The gateway forwards Messages API requests from many business customers to Claude. This note records four decisions.

**Customer attribution.** We will adopt user profiles, available since October 20, 2026, through the `/v1/user_profiles` endpoints. They tell Anthropic which of our end customers a request is for. For an operator of a platform or gateway, or a reseller of API access, this means a safety enforcement action can be applied to one end customer and not to the whole organization. Both the Claude SDK and the `ant` CLI support the endpoints, so application code and operations scripts can each manage profiles.

**Spending breakdown.** Internal dashboards will read from the Usage and Cost Analytics API, which is in beta and needs the `analytics-usage-cost-2026-08-24` header. It filters and groups usage and cost by dimensions such as model, workspace, API key, and the user or service account behind a request. We plan one view by model and one by workspace.

**Body size limit.** On the first-party Claude API, the Messages API and the Token Counting API have accepted requests up to 128 MB since October 28, 2026, up from 32 MB. The gateway will apply the 128 MB ceiling to that route only, because the increase was announced for the first-party API.

**Second route through Google Cloud.** We are evaluating Claude Models on Google Cloud (Anthropic managed), launched on October 22, 2026. Anthropic operates this Claude API, and we would reach it through our own Google Cloud project. Access would be governed by Google Cloud IAM, and billing would run through Google Cloud Marketplace. Fast mode is offered there for Claude Opus 5.5, which matters for the latency-sensitive customers who use that model.